Code signing for a Zoom Meeting SDK app on Windows should exclude the SDK's protected files, such as `CptHost.exe`, `CptShare.dll` and `zzhost.dll`, during build and deployment. The Zoom plugin's deployment guide in Anthropic's knowledge-work-plugins repository explains why: these files cannot be re-signed or have new digital signatures added. A signing step that includes them leads to fatal errors and to the error numbered 105035.